Claude Tag on-call, which puts Claude on call for incident response in Slack, is available on two plans: Team and Enterprise. Access to setup differs between them. On the Team plan, any member of the organization can open `claude.ai/oncall` and run setup. One limit applies to those members: a change that affects the whole organization saves only if the account making it has permission for that change.